The `<Host>` elements for `Presentation` are the PowerPoint entries in the Claude Office add-in manifest generated by the claude-for-msft-365-install plugin. They appear in two parallel lists. The top-level `<Hosts>` list uses `Name="Presentation"`, and the list under `<VersionOverrides>` uses `xsi:type="Presentation"`. Dropping PowerPoint means removing the entry from both lists, since removing only one leaves the manifest inconsistent. The `xsi:type` block spans multiple lines and has to be deleted whole:

```xml
<Host xsi:type="Presentation">...</Host>
```